**Q: I work in marketing. What does the product-legal plugin keep on file about how our company treats ad copy and claims?**

Four things are recorded under "Marketing claims" in the practice profile, the configuration file written by the plugin's cold-start-interview skill in Anthropic's claude-for-legal repository.

The first is the reviewer, either product counsel or a separate marketing legal function. The second is the stance on comparative claims such as "faster than X": allowed with substantiation, discouraged or never. Third comes the substantiation standard, meaning what is required before a claim ships. The last entry lists commonly rejected claims, taken as patterns from the seed documents (past launch reviews read during setup). The template's examples there are "always-on", "guaranteed" and unqualified superlatives.